A paid plan was the condition for using two features that Anthropic announced for its Microsoft add-ins. Every paid plan included skills (repeatable workflows) in Excel and PowerPoint at announcement. Any Mac or Windows user on such a plan could also try, as a beta, the improved communication linking Claude for Excel with Claude for PowerPoint.